**`this release runs chart 2.x, and this is chart 3.x`**

This MCP tunnel setup error in Claude Enterprise reports a mismatch between Helm chart versions, and it has two fixes. To move to chart 3, which has `tunnel` in the chart address, follow Upgrading from research preview with a new `values.yaml`. To stay on chart 2, use the address with `mcp-tunnel`, whatever your install's name is, and leave `tunnel.connectTokenSecret` out of your values.